After each edit to her invoice-processing skill, Fatima types one or two requests off the top of her head to see whether the agent picks it up. She can't tell whether her changes help, because she never tries the same things twice and never tries requests that ought to be ignored.

The systematic method for Agent Skills is a set of eval queries. These are realistic user prompts, each labeled according to whether it should or shouldn't trigger the skill. The target is roughly 20 in total, split into 8-10 that should trigger and 8-10 that should not. For Fatima, that means writing 8-10 prompts where the invoice skill ought to load and 8-10 where it ought to stay out, then using that labeled set to test the `description` in her `SKILL.md`.